**Q: Honestly, when a holding won't resolve I'd rather just say "you choose" and let Claude pick a substitute. That counts as my approval, doesn't it?**

Not under the /pre-meeting skill of Claude for Financial Advisors. "You choose" authorizes a substitution without making it, and deciding which security stands in for another is a selection judgment the skill doesn't make. The proxy matters because it sets the base that every risk, scenario and concentration figure in the prep doc's Portfolio Review is read against. Claude is told to put the choice back to you with what the platform's security search returned, what each candidate is, and a reminder that excluding the position needs no pick. If you press again, it says so plainly and asks again. The position stays unresolved until you name a security or exclude it.